**JCT and Anthropic plan prices**

JCT, the Japanese consumption tax, is added to all Anthropic plan prices for Japanese customers starting April 1, 2026. The rate is 10%, so the customer pays the plan price plus a further tenth of that price in tax. JCT covers every plan rather than selected ones, and it is applied to all invoices from April 1, 2026 onwards.